**Small startup, tight budget, lots of user posts to screen. Is a smaller Claude model a sensible choice?**

Yes. When costs are a concern, Claude Haiku 5.5, a smaller and cost-effective model, is an excellent choice for content moderation. Think about how much data you process, since data size is an important consideration in picking the model.

For scale, Anthropic estimated the bill for a social media platform with 1 billion posts per month at 100 characters each. At $0.10/MTok (per million tokens) for input, Claude Haiku 5.5 comes to $2,860 for 28,600 MTok. Output at $0.50/MTok adds $750 for 1,500 MTok. The monthly total is $2,860 + $750 = $3,610 USD. Treat it as an estimate, because actual costs might differ.